Teams deciding whether to put per-customer Linked billing credentials into production should weigh two cautions: the software might not suit production use, and its behavior, parameters and endpoints can change before the beta ends. The legal footing is your agreement with Anthropic (the Commercial Terms of Service are one such agreement) plus the Service Specific Terms. All of this follows from Claude Platform OAuth being prerelease software, which Anthropic labels a Beta Service.